**Q: What's the minimum I need to build for an always-on agent's event inbox?**

Three components make up the simplest version described in Anthropic's guide "Building always-on agents." The event inbox is where every trigger, such as a webhook or background job, lands before the agent runs, and its parts are:

- A durable list of events, usually a database table.
- A handler, usually an HTTP endpoint, that writes events to the list.
- A worker, usually a background service, that reads from the list.

The handler also wakes the worker when it writes an event, and the worker starts a run for whatever is pending.